Claude Managed Agents for Amazon Bedrock can serve any industry, according to Anthropic, which singles out public sector teams as ones that will find it particularly effective. The example tasks Anthropic gives are preparing benefits cases for staff review, document processing and IT modernization. In each case the agents work under the AWS security controls that those teams already run.